**`networkPolicy.enabled` and `networkPolicy.mcpServers` in the MCP Tunnels chart**

`networkPolicy.enabled: true` is an optional Helm value for MCP Tunnels (private beta) that restricts the tunnel pod's outbound traffic at the network level.

```yaml
networkPolicy:
  enabled: true
```

Its companion, `networkPolicy.mcpServers`, identifies the upstream MCP servers by pod label selectors or CIDR ranges; the chart's values file has an example. Egress rules letting cloudflared, Cloudflare's tunnel agent, reach Cloudflare's edge are already part of the policy. The setting depends on the cluster's CNI supporting Kubernetes NetworkPolicy.